Two moments around a tool call have a hook attached in the Claude marketplace plugin Agentforce ADLC, which supports work on Agentforce `.agent` files: the moment before the call and the moment after it. The hook for the period following a tool call is named `PostToolUse`, and the one that fires ahead of the call is named `PreToolUse`.